Following a policy gap to closure requires a record of what the regulation demands, who owns the fix and where the work stands. Anthropic's claude-for-legal regulatory-legal plugin captures this in entries with the fields id, requirement, regulation, policy_affected, gap_type, owner, owner_slack, opened, due, status_verified, status, notified and resolution. Two fields change at set moments: `notified` turns true after the owner's assignment notice is sent, while `resolution` stays empty until close. The entries live in `~/.claude/plugins/config/claude-for-legal/regulatory-legal/gap-tracker.yaml`, the tracker kept by the gap-surfacer skill.